`client.Beta.Agents.Create` creates a Managed Agents (beta) agent in the Anthropic C# SDK. `Name` labels the agent, `Model` takes a `BetaManagedAgentsModelConfigParams` whose `ID` is the model ID, `System` holds the system prompt, and `Tools` lists the tools.

```csharp
using Anthropic.Models.Beta.Agents;

var agent = await client.Beta.Agents.Create(new()
{
    Name = "Coding Assistant",
    Model = new BetaManagedAgentsModelConfigParams { ID = "claude-opus-5-6" },
    System = "You are a helpful coding assistant.",
    Tools = [toolset],
});
```

The variable `toolset` is a `BetaManagedAgentsAgentToolset20260401Params` built beforehand.